**How long will a given Claude model stay around? One page for all of them?**

There is one: "Model deprecations" on Claude Platform, at https://platform.claude.com/docs/en/about-claude/model-deprecations. For every Claude model, it gives the lifecycle status and the retirement commitments.

Claude Fable 5 shows what those two pieces of information look like. Its status is Active (legacy), and its retirement will come no sooner than June 9, 2027. That date is the earliest possible retirement, not a scheduled shutdown. The model, released June 9, 2026, is still available, although you should consider migrating to Claude Fable 5.2, the current Fable model. For any other Claude model you depend on, check its status and commitment on the Model deprecations page.